An editor at a trade newsletter spends hours opening links and comparing quotations in drafted research briefs. He wants those checks to happen, and the draft to be revised, before it reaches him.

The Claude Managed Agents notebook `CMA_verify_with_outcome_grader.ipynb`, in the anthropics/claude-cookbooks repository, builds a grade-and-revise loop with Outcomes. A writer drafts a cited research brief. A stateless grader then fetches every URL and checks every quote against a rubric. The grader's feedback drives revisions until the brief passes.

On the API side, the notebook covers `user.define_outcome` and the `span.outcome_evaluation_*` events. It also teaches the part closest to his own craft, which is how to write a rubric the grader can act on.